Customer-managed encryption keys (CMEK), which let Anthropic encrypt certain stored Claude data with a key that the customer holds, can be set up only by someone with the right role. The role depends on the product:

- Claude Platform: Organization Admin
- Claude Platform on AWS: Admin
- Claude Models on Google Cloud (Anthropic managed): Claude Admin (`roles/claude.admin`)
- Claude Enterprise: Owner or Primary Owner